**Each night my job re-sends the same Claude Tag configuration. Most requests log nothing, but the ones with a secret do. Bug?**

That's expected behavior. With the Claude Tag API, a beta for Claude Enterprise organizations, a request that changes nothing records no Activity Feed event. Re-sending a value that is already stored is therefore silent.

The exception is a request that sends a secret. The rule that "no change means no event" doesn't cover it, which explains the entries from your nightly job. Don't count on the feed staying quiet for those requests, even when everything else in them matches what is stored. As with any Claude Tag event, the feed records it only while the Compliance API is on.